Two cofounders split their work: one draws screens, the other writes code. The first has finished a checkout screen and wants to pass it on to be built. The second is in the middle of a coding session and realizes that a new page needs designing.

Anthropic's June 17, 2026 beta update to Claude Design offers a route for each of them. The cofounder with the finished screen can hand the design from Claude Design to Claude Code. The one who is already coding can begin from the other end, by using this command in a Claude Code session:

```
/design
```

Anthropic presented both routes as ways of making it easier to move between design and code. Work can start in Claude Design and end in Claude Code, or it can start from Claude Code.